**Can I at least tell from the Compliance API which Security posture attestations have a written justification attached? A yes/no flag would be enough.**

Not even a flag is available. An Activity Feed activity leaves out the comment and gives no sign that one exists, and the current-results endpoint returns no comments either.

Here is where those comments come from. When someone attests on the Security posture page in claude.ai, recording how the organization stands on a control, the page can ask a question, and in some cases it requires an answer. The answer is stored with the attestation as its comment, with a limit of 2,000 characters. Since the Compliance API exposes none of this, a report built on it can't separate commented attestations from uncommented ones.